An agent streaming from the Claude API can overlap tool execution with the model's remaining output. The stop reason isn't known yet at that moment, so the loop knowingly skips the usual step of checking it before execution; only tools that are read-only and independent qualify. The signal to begin is the streaming event that closes the individual tool call, `content_block_stop`, and every tool call gets its own.